**Staff who want to chat, not code**

The translators at a localization agency want to work with Claude in the claude.ai app, keeping chats and reference files together by project. The agency's developer, asked to get this running for the company, knows only the screens he uses for API work and wonders where to begin.

The agency needs to work in its Claude Enterprise organization, the kind meant for using Claude apps such as claude.ai. It holds what the translators care about: members, chats, projects, and files.

One location covers the first setup and the later upkeep. He opens Organization settings in claude.ai, at claude.ai/admin-settings, to set the organization up, and returns there to manage it. The Claude Console is where a Claude Console organization, the kind for building with the Claude API, is managed.